# How to run Claude Code self-hosted runners behind a corporate egress proxy

Self-hosted environments for Claude Code cloud sessions (public beta on Team and Enterprise plans, off by default) support corporate egress proxies. A runner is the process on your hosts that executes sessions, and the orchestrator is an optional autoscaling component that starts runners.

1. **Plan for outbound traffic only.** Anthropic requires no inbound connectivity. The runner reaches `api.anthropic.com` over HTTPS to poll for work and to post setup-progress and failure events, and those polls double as its heartbeat.

2. **Set the proxy variables in each process's environment.** The runner and the orchestrator both honor proxy and mTLS environment variables such as `HTTPS_PROXY` and `NO_PROXY`. The hostnames below are placeholders:

   ```bash
   export HTTPS_PROXY=http://proxy.example.com:8080
   export NO_PROXY=git.internal.example.com
   ```

   These variables apply to control-plane calls, the built-in clone for HTTPS remotes, and the WebSocket of the orchestrator's SCM connector. Sessions inherit them from the runner.

3. **Expect no SCM connector tunnel.** The optional connector isn't available, so its WebSocket to `api.anthropic.com` doesn't open even though the variables cover it.

4. **Turn off response buffering.** Sessions stream with server-sent events over HTTPS, so any proxy in the path must not buffer responses. A session that a runner picks up, but in which Claude never answers the first message, may point to how the proxy treats long-lived responses.

5. **Add proxy authentication if required.** When the proxy demands a `Proxy-Authorization` header, the runner can add it to each connection it opens to the proxy. The `--proxy-authorization-command` and `--proxy-authorization-file` flags can't be combined with the runner's `--agent-proxy-url` flag.